**Surely a plain renewal is exempt from the hidden-comment block? I'm not editing anything.**

It isn't exempt. The Security posture page in claude.ai applies its comment-related refusals identically to a renewal with the same value and to a switch to another value. The block is deliberate: saving might delete a comment that is hidden from you, and the page refuses in order to protect it.

The refused attempt itself has no side effects on the attestation, which stays exactly as it was. It also leaves no trace in the Activity Feed, which records no activity for a refused save. This holds for both messages, the one about a comment the page no longer shows for your organization and the one about a comment that couldn't be loaded.